**Answering several tool calls in one message**

When a Claude API reply holds several `tool_use` blocks, an agent loop can execute them in parallel and send every result back together. A single user message carries one `tool_result` block per call, matched by `tool_use_id` and ordered as the calls were made.

```python
blocks = [
    {"type": "tool_result", "tool_use_id": b.id, "content": r}
    | ({"is_error": True} if r.startswith("ERROR: ") else {})
    for b, r in zip(uses, results, strict=True)
]
history.append({"role": "user", "content": blocks})
```

Here `results` comes from `ThreadPoolExecutor(max_workers=8)`, and the preceding assistant turn was stored whole as `m.content`, with its thinking blocks. The Python function that does this is `run_task()` in the Claude Cookbook's latency optimization guide.